Luis is reviewing a junior colleague's Claude Code plugin, which launches a local tool program. The code prints log lines to standard output, reads its settings from standard input, and refers to files by relative paths. He wants a checklist to hand back.

For stdio Model Context Protocol (MCP) servers, which run as local child processes, the plugin-dev mcp-integration reference lists best practices that cover each point. Paths should be absolute or use `${CLAUDE_PLUGIN_ROOT}`, as in `${CLAUDE_PLUGIN_ROOT}/servers/my-server.js`. Configuration should arrive through `args` or `env`, not stdin. Server crashes should be handled gracefully. Logs belong on stderr rather than stdout, because stdout is for the MCP protocol. Luis asks his colleague to move the logging to stderr, pass the settings as arguments or environment variables, fix the paths and add crash handling.